`skills/rest-api/references/reports.md` is the Reports reference of the rest-api skill in the partner-built Zoom plugin, a Claude plugin kept in the GitHub repository anthropics/knowledge-work-plugins. Titled "REST API - Reports", the file documents Zoom REST API endpoints for accessing meeting statistics, usage reports and analytics data. It lists report endpoints for daily usage, meeting details, meeting participants, webinar participants and active or inactive hosts, shows two sample JSON responses, and names the required scope.